# Decision guide: limiting what the GitHub connector can change in Claude Desktop on 3P

A GitHub entry in the `managedMcpServers` key of Claude Desktop on 3P (third-party) has three controls over what Claude can do. They matter most when the entry has no `clientId`, because Claude then borrows the person's GitHub CLI (`gh`) sign-in, once they agree at **Connect**, and holds all of its access within these three settings.

**Should Claude never write to GitHub?** Set the boolean `readOnly`. The server then offers only read tools and registers no write tools at all.

**Should only some tool groups exist?** Fill in `toolsets`, a comma-separated list of github-mcp-server toolsets. A blank value gives the bundled server's default toolsets.

**Should Claude write, with a person checking?** That is the standard behavior. Unless `toolPolicy` says otherwise, a person approves each tool that changes something, either per call or, outside Code, per task. A task in Auto mode works differently: there the safety check decides.

**Should some writes skip approval?** Use `allow` in `toolPolicy`, the entry's tool policy, and note what a broad rule misses. A `"*"` or other wildcard `allow` leaves out seven tools:

- `merge_pull_request`
- `push_files`
- `create_or_update_file`
- `delete_file`
- `actions_run_trigger`
- `pull_request_review_write`
- `delete_repository`

To allow one of them, name it explicitly. An `allow` by name covers these tools when it is set by MDM (device management), by a server that MDM names, or by the Admin Console.